A drift-detection job at a crop-insurance quoting company compares each trusted identity provider on Claude Platform with a file in Git and corrects the differences. The provider that also signs tokens for the job's own admin access never gets corrected.

These records are Workload Identity Federation (WIF) federation issuers. In the Claude Admin API, one issuer is read with `GET` and updated with `POST` at the same path:

```
/v1/organizations/federation_issuers/{issuer_id}
```

Updates have a limit. An OAuth caller cannot update an issuer that backs a federation rule whose `oauth_scope` is anything other than `workspace:developer` or `workspace:inference`. The stubborn issuer backs the job's `org:admin` rule, so it falls under that limit.

To see which issuers are affected, the job can list each issuer's rules in Python with `client.organization.federation.rules.list(issuer_id="fdis_...")` and leave alone any issuer tied to a rule with another scope.